Ravi, a test engineer, has written his own scripts to check whether MCP servers follow the spec. He recalls a steering group on that subject and is puzzled about its fate.

SEP-1302 (created 2025-08-05, Final), which formalized Model Context Protocol Working Groups and Interest Groups, included a suggested migration path for existing groups. It marked three Steering groups for retirement: Connection Lifetime, Streaming and Spec Compliance. Spec Compliance came with a note calling it a good idea but stale, and saying it would be good for someone to spearhead a new Working Group, the type of group that produces SEPs or community-owned implementations. Ravi could take that up by filling in the Working Group template, naming facilitators, explaining the use cases and stating his first intended Issue, PR or SEP. The SEP is a historical record, so later developments are not shown in it.